**The thread's shell in a cloud environment**

The thread's shell is shared by every script of that thread when a Claude Managed Agents session uses async tools (beta) in a cloud environment. As a result, the server can delay a `bash` call until the thread's running `bash` call ends, no matter which script made the running call. A call that is waiting for your confirmation doesn't hold the shell. Calls made after it can therefore run first.